**Q: How long a document can Claude take in at once?**

That depends on the context window, which is the amount of material Claude can take in within a single conversation, measured in tokens. Claude's context window can ingest 200K+ tokens, or about 500 pages of text or more. This is what lets Claude consider extensive uploaded documents together in one conversation. A larger window of up to 1M tokens exists under two conditions: you need to be on a Pro, Max, Ultra, Team or Enterprise plan, and you need to be using a supported model. The Free plan is not among those listed for 1M tokens.